**My manager sent me a link to the Claude Code ROI Measurement Guide and asked me to skim it before our meeting. What ground does it actually cover?**

It covers five areas. Telemetry setup comes first, as a complete Prometheus and OpenTelemetry configuration. Cost analysis follows, with real usage patterns and pricing breakdowns across different plans. The third area is productivity metrics, meaning key indicators for measuring developer efficiency. Fourth is a framework for calculating ROI, short for return on investment. The last is automated reporting, which integrates with Linear for productivity reports. All five belong to the guide in the anthropics/claude-code-monitoring-guide repository on GitHub, which is about measuring Claude Code usage in a development organization.